To keep storage costs down, Daniel's observability team discards everything below error severity as it passes through their OpenTelemetry collector. Now the security group complains that they see Claude Desktop's failed sensor installs but never a successful one.

The pipeline rule explains it. Claude Desktop reports the install of an EDR (endpoint detection and response) sensor in Claude's virtual machine with two events. `lam_vm_edr_extension_install_failed` has severity `error` and survives Daniel's rule. `lam_vm_edr_extension_install_completed` has severity `info`, so a pipeline that keeps only `error` records drops it, even though Claude Desktop 5.1231.0 and later send it at the default `otlpDesktopLogLevel` of `error`. Earlier versions need `info` or `debug` to send it.

Daniel should filter these records on the event name instead of on severity, keeping both names regardless of their severity.